A developer limiting Claude's output might want one API call to both return values in a schema and support checking the answer against the developer's own content. The Claude API doesn't allow that pairing within a single request. The first capability is structured outputs and the second is citations, and any given request has to leave out one of these features.